Structured outputs on Claude Platform carry qualified eligibility for zero data retention (ZDR), with restrictions that apply to Covered Models. Prompts aren't stored, and neither are Claude's outputs. The JSON schema alone is cached, and it stays in the cache for up to 24 hours since its last use. Strict tool use, which is enabled by setting `strict: true` on a tool, runs through the same grammar pipeline, so these terms cover it as well.